**A sprint's timeline in the /sprint-planning template**

The /sprint-planning skill, part of Anthropic's product-management plugin in the knowledge-work-plugins repository, ends its plan template with a Key Dates table of four events. The sequence below places other parts of the plan around those events.

**Planning.** The skill is invoked as follows, and its argument hint is "[sprint name or date range]":

```
/sprint-planning $ARGUMENTS
```

Two of its tips bear on what the team commits to. One advises identifying stretch items, so the team knows what to cut if work takes longer than expected. The other concerns carryover, meaning work unfinished in the last sprint: understand why something didn't ship before re-committing to it. The plan also includes a Risks table, where every risk is recorded with its impact (what happens) and its mitigation (what to do).

**Key date 1: Sprint start.** This is the first row of the Key Dates table.

**Key date 2: Mid-sprint check-in.** The template gives this event its own dated row between the start and the end.

**Key date 3: Sprint end / Demo.** The end of the sprint and the demo share one row. For judging whether work is finished, the template supplies a Definition of Done checklist with four items:

```markdown
### Definition of Done
- [ ] Code reviewed and merged
- [ ] Tests passing
- [ ] Documentation updated (if applicable)
- [ ] Product sign-off
```

Only the documentation item is conditional.

**Key date 4: Retro.** The retrospective is the last row in the table.